**Three context-management edit types in the Anthropic Go SDK. Which beta string goes with which?**

Two different betas are involved, so the string depends on the edit that you put in `ContextManagement`:

| Edit type | Beta string |
|---|---|
| `BetaCompact20260112EditParam` (compaction) | `compact-2026-01-12` |
| `BetaClearToolUses20250919EditParam` | `context-management-2025-06-27` |
| `BetaClearThinking20251015EditParam` | `context-management-2025-06-27` |

The two clearing edits need the context-management beta and not the compaction one. When you switch a Claude API request from compaction to either clearing edit, change the `Betas` field on `anthropic.BetaMessageNewParams` along with the edit:

```go
// Compaction
Betas: []anthropic.AnthropicBeta{"compact-2026-01-12"},

// Clearing tool uses or clearing thinking
Betas: []anthropic.AnthropicBeta{"context-management-2025-06-27"},
```

All three edits are beta features, and requests that use them are sent with `client.Beta.Messages.New`.